**I run several workers polling the Compliance API Activity Feed on a schedule. If each gets its own key, each gets its own quota, correct?**

Extra keys don't add quota. The shared limit is 600 requests per minute for each parent organization, and one budget serves every key under that parent: Compliance Access Keys and the Admin API keys of all linked organizations.

Plan around the total. Add up the request rate across all keys, linked organizations and concurrent workers, and keep that sum below the shared limit. At run time, read the `anthropic-ratelimit-requests-remaining` response header, which gives the budget left in the current window, and slow your polling as it falls so that you ease off before reaching the limit.